**A dry run for embedded images**

Finding out whether Claude would resize a chart image doesn't require inference. Embed it as base64, add `"transformations": {"oversized_image": "error"}` to the block, and submit it for a token estimate; a rejection matches the one the Messages API would give. The dry run can't handle URL or file ID images, which it refuses without fetching. Passing it is also no promise of acceptance, since the estimate comes from dimensions without full processing and the real request may still be rejected. The endpoint is Token counting.